**`client.organization().plugins().shares()` in the Anthropic Rust SDK**

`client.organization().plugins().shares()` is the Anthropic Rust SDK resource for the shares of an organization plugin. It has exactly one method, `list(ShareListParams)`. That method sends `GET /v1/organizations/plugins/{plugin_id}/shares` for the plugin identified by `{plugin_id}`, and awaiting it returns `Page<PluginShare>`, a page of `PluginShare` items.

```rust
// params: ShareListParams
client.organization().plugins().shares().list(params).await
```